A `chat` function that returns a plain string must locate the text among the response's content blocks. When that function uses compaction, a beta Claude API feature for Fable / Mythos 5/5.1/5.2, Opus 4.6+ and Sonnet 4.6+ that summarizes earlier context, its TypeScript annotations come from the SDK's beta types. The stored turns use `Anthropic.Beta.BetaMessageParam`, and the type guard narrows to `Anthropic.Beta.BetaTextBlock`.

```typescript
const messages: Anthropic.Beta.BetaMessageParam[] = [];

async function chat(userMessage: string): Promise<string> {
  messages.push({ role: "user", content: userMessage });
  const response = await client.beta.messages.create({
    betas: ["compact-2026-01-12"],
    model: "claude-opus-5-6",
    max_tokens: 16000,
    messages,
    context_management: { edits: [{ type: "compact_20260112" }] },
  });
  messages.push({ role: "assistant", content: response.content });
  const textBlock = response.content.find(
    (b): b is Anthropic.Beta.BetaTextBlock => b.type === "text",
  );
  return textBlock?.text ?? "";
}
```